**Q: We have a kanban board where cards move between columns. Is that one action or several for Claude's browser use tool?**

Either is possible in `browser_toolset_20260801`. The single-call route is `left_click_drag`: your executor presses at the `from` coordinate, drags to the `target` coordinate, and releases.

A custom drag is split into separate steps. `left_mouse_down` presses the left button at a coordinate and keeps holding it, and `left_mouse_up` later releases it at a coordinate. The two are meant to be paired.

All three members accept coordinates only (the `CoordinateTarget` shape), so an element reference for the card won't do. The API doesn't check coordinates, which makes validating them against your viewport the executor's job.